# Troubleshooting: Add Workspace To Service Account fails

This entry covers failures of `POST /v1/organizations/service_accounts/{service_account_id}/workspaces`, the Claude API beta organization method that adds a service account to a workspace.

**The request was authenticated with an Admin API key.** Admin API keys do not work on this endpoint. Switch to an OAuth access token with the `org:admin` scope. Such a token comes from `ant auth login --scope org:admin` or from a workload identity federation rule, and it is sent as the bearer token in the `Authorization` header.

**The response is HTTP 400.** Check whether the workspace named in `workspace_id` has been archived. Archived workspaces return 400 from this method.

**The service account is rejected.** An archived service account cannot be added to a workspace. Look at the state of the account whose ID is in the URL path.

**The response is HTTP 403.** Read `error.details.error_code` in the response body. This method has one specific code, `sandbox_egress_restricted`, which is returned with status 403.

**The body asks for the billing role.** A service account can never hold `workspace_billing`. The `workspace_role` parameter has the type `BetaNoBillingWorkspaceRole`, whose values are `workspace_admin`, `workspace_developer`, `workspace_restricted_developer` and `workspace_user`. Send one of those four.

**Something else came back.** Like any method of the Claude API, this one can also return the general HTTP errors, so a failure does not have to match one of the cases above.